The regression suite in Stage 1 (Default Attack Surface Reduction) of the Claude Security plugin's attack-surface-analysis skill covers all basic functionality of a default install: front end, login, content creation and editing, feeds, search, API writes, and whatever else the target's defaults offer. Claude writes it to pass on the ungated default install, which serves as the baseline, and to pass unchanged with every reachability gate applied. A gate that, by Claude's reading, would break any check is not a zero-behavior-change gate and is reworked or dropped.